**Which principal runs a Claude managed agent by default**

When a developer creates an agent in Claude Managed Agents without choosing an execution principal, its runs execute under a service account that Anthropic manages. No ID, ARN or name has to be given for it, unlike the AWS role option, which takes a `role_arn`. Three forms of the beta Create Agent request (`POST /v1/agents`, header value `managed-agents-2026-04-01`) lead to this default: omitting `execution_identity`, setting it to null, or stating it explicitly as `{"type": "service_account"}`.